A security team can evaluate the Microsoft Purview sensitivity labels (MIP labels) on a claude.ai upload and never look through the whole file. This works because the file frame, the request that a file check sends to the AI security server, carries metadata and labels, while content is optional. Content is added only when **Send file content** is turned on. File checks belong to Inference hooks and are in beta for Claude Enterprise organizations.